Success with one Claude model does not settle whether the same instructions will serve another: wording that is ideal on Opus may have to be expanded for Haiku. The cause is that packaged instructions extend a model, and their effectiveness rests on that model. Developers who intend to share an Agent Skill across model families should therefore try it on each one in the plan and write instructions that suit the whole group.